`@mcp.tool()` decorates the one function in `hello_server.py`, the sample Python server of the MCP tunnels quickstart on Claude Platform (research preview). The script creates an `MCPServer` named `hello-server` and runs it on port 9000 with the `streamable-http` transport. Its container runs `pip install --quiet mcp` at startup and then the script.

```python
from mcp.server import MCPServer

mcp = MCPServer("hello-server")


@mcp.tool()
def hello(name: str = "world") -> str:
    """Say hello to someone."""
    return f"Hello, {name}!"


if __name__ == "__main__":
    mcp.run(transport="streamable-http", host="0.0.0.0", port=9000, stateless_http=True)
```